A token endpoint at `https://api.example.com/token` can be paired with the issuer `https://www.example.com`, because the hostnames differ but the registrable domain is shared. That shared domain is what Claude's Enterprise Managed Auth requires of `token_endpoint` relative to `issuer` in a connector's authorization server metadata. A second condition comes from RFC 8414 section 3.3: the URL from which Claude fetched the metadata and the published `issuer` have to match. Enterprise Managed Auth, on Team and Enterprise plans, signs users in without a consent screen.